Feeding times at a zoo are reissued daily as a PDF, which a Java job uploads so that Claude can answer visitors. The developer wants each sheet to lapse after a day without tracking dates by hand.

The Claude Files API supports an expiry per upload. In the Claude Java SDK it is one extra builder call, `.expiresInSeconds(86400L)`, placed between `.file(...)` and `.build()`:

```java
FileMetadata temporary = client.files().upload(
    FileUploadParams.builder()
        .file(Paths.get("/path/to/doc.pdf"))
        .expiresInSeconds(86400L)
        .build());
System.out.println(temporary.id() + " " + temporary.expiresAt());
```

The file expires 86,400 seconds, or one day, after the upload, and that value can't be changed afterwards. Once it lapses, a message that references the file fails, so the job should switch to the new sheet's ID each day. This expiry is not a guaranteed-deletion control. The code sends no beta header, which needs SDK 2.56.0 or later.